**Recipe: collect every remote session ID with a shell loop**

The loop below walks the Compliance API's list of remote sessions, which include Cowork sessions in the cloud and Claude Tag sessions from Slack, and prints each ID. It works for Claude Enterprise organizations (coverage of some products is in beta) and uses `curl` and `jq`.

```bash
page=""
while :; do
  args=(--data-urlencode "created_at.gte=2026-06-01T00:00:00Z"
        --data-urlencode "limit=500")
  [ -n "$page" ] && args+=(--data-urlencode "page=$page")

  body=$(curl --fail-with-body -sS -G \
    "https://api.anthropic.com/v1/compliance/apps/sessions/remote" \
    -H "x-api-key: $ANTHROPIC_COMPLIANCE_ACCESS_KEY" \
    -H "anthropic-version: 2026-10-21" \
    "${args[@]}") || exit 1

  echo "$body" | jq -r '.data[].id'
  page=$(echo "$body" | jq -r '.next_page // empty')
  [ -z "$page" ] && break
done
```

The credential in `x-api-key` must be a Compliance Access Key that holds the `read:compliance_user_data` scope. An Admin API key (`sk-ant-admin01-...`) gets 403 Forbidden here.

`created_at.gte` sets the earliest creation time in RFC 3339 format, and `--data-urlencode` encodes it for the query string.

Each response carries sessions in `data` and a token in `next_page`. The loop returns that token as `page` and exits once it is `null`. With the default `order_by=created_at`, the newest sessions arrive first.

Setting `limit=500`, the maximum, replaces the default of 100 and reduces the number of calls. The count matters because each call is charged to the shared Compliance API rate limit and also to a second request budget reserved for the remote session endpoints.

The list holds metadata only. Transcripts come from `GET /v1/compliance/apps/sessions/remote/{session_id}/messages`, one session at a time, with the same scope and the same two limits. Neither endpoint can modify a session.